**Recipe: a context-size readout for a compacting chat**

Goal: after each turn, print how many tokens the conversation takes up now and how many it originally held. The chat uses the Python SDK, `claude-opus-5-6` and threshold compaction, the beta feature in which the Messages API summarizes older context at a token trigger and returns the summary as a `compaction` block.

**Step 1. Store complete responses.** Append the user message, send the request with the edit, and save the full content list.

```python
messages.append({"role": "user", "content": user_message})
response = client.beta.messages.create(
    betas=["compact-2026-01-12"],
    model="claude-opus-5-6",
    max_tokens=16000,
    messages=messages,
    context_management={"edits": [{
        "type": "compact_20260112",
        "trigger": {"type": "input_tokens", "value": 100000},
    }]},
)
messages.append({"role": "assistant", "content": response.content})
```

Because `response.content` is appended whole, a `compaction` block lands in `messages` automatically. Saving just the reply text would leave the block out.

**Step 2. Count with the same beta and the edit.**

```python
count_response = client.beta.messages.count_tokens(
    betas=["compact-2026-01-12"],
    model="claude-opus-5-6",
    messages=messages,
    context_management={"edits": [{"type": "compact_20260112"}]},
)
print(f"Current tokens: {count_response.input_tokens}")
print(f"Original tokens: {count_response.context_management.original_input_tokens}")
```

**Step 3. Interpret the output.** The call goes to `/v1/messages/count_tokens`, which applies whatever `compaction` blocks the prompt already contains. The first number is therefore the effective size after previous compactions, and the second is the original token count. Step 1 matters here, since the endpoint can apply only the blocks that are in the prompt.

The readout does not shrink the conversation. Token counting triggers no new compaction, so a new summary has to come from the `create` call.